Project tags, a beta feature on Claude Enterprise plans, label Claude projects with an organization's own codes so that most spend in those projects can be viewed by code. A tag is the reporting category, such as `cost_code`, and a value is the code itself, such as `CC-1042`. Both tag names and tag values are visible to all users in the organization. For that reason, sensitive information should be kept out of tag names and values, whether an owner is creating a tag or a project editor is setting a value.